**Porting notes: from Claude API JSON examples to C# properties**

Developers who learned the Claude API from raw JSON can carry most of that knowledge into the Anthropic C# SDK. The wire format, meaning the JSON sent over HTTP, uses snake_case field names. The SDK exposes each field as the PascalCase equivalent.

| Wire field | C# expression |
|---|---|
| `stop_reason` | `response.StopReason` |
| `output_tokens` | `response.Usage.OutputTokens` |

When the wire name is known, write the PascalCase property and compile. Hunting for `output_tokens` inside `Anthropic.dll` with `strings` turns up nothing, since the DLL stores snake_case names differently.

Two request properties are worth memorizing with their exact casing, because both end in a capitalized `ID`:

- `UserProfileID` on `MessageCreateParams` receives the id of a user profile. Profiles come from `client.UserProfiles`, a non-beta area with `Create(...)`, `Retrieve(id)` and `List()`.
- `PreviousMessageID` sits inside the cache diagnostics setting, written `Diagnostics = new() { PreviousMessageID = ... }`. Cache diagnostics are also non-beta, and their companion types are `CacheControlEphemeral` and `ContentBlockParam`.

For a class or property whose name is still unknown, search the installed package for a fragment of it:

```
strings ~/.nuget/packages/anthropic/*/lib/*/Anthropic.dll | grep -i <term>
```

Put the candidate name into `Program.cs` and build. A wrong member produces `error CS1061: 'X' does not contain a definition for 'Y'` within a few seconds. Skip the temptation to dump members with a `dotnet run` reflection probe, because its first compile is slow enough that many environments push it into the background and leave you polling for a result.